**Q: I assumed the 4.5 and 4.6 generation of Claude, and Opus 3, had no marking at all. What do they really support?**

They support more than that. Claude Opus 4.6, Opus 4.5, Sonnet 4.6, Sonnet 4.5, and Haiku 4.5 embed text watermarks on first-party surfaces and through the cloud partners AWS, Google Cloud, and Microsoft Foundry. They also support Content Credentials in files, which are signed provenance metadata following the C2PA open standard. One caveat applies: setting temperature, top_p, or top_k to a non-default value can make their text watermark unreliable.

Claude Opus 3 is more restricted. Its marking support is limited to first-party surfaces, and its text watermark carries the same caveat about non-default temperature, top_p, or top_k.